Getting a self-authored skill onto an agent in Claude Managed Agents involves two calls with different beta status. Attaching the skill to the agent remains a Managed Agents beta call. The earlier step, putting the skill into the workspace as a zip or as files and receiving a `skill_*` id, requires no beta header, because that interface has left beta. The upload goes to `POST /v1/skills`, which belongs to the Skills API.